Claude's output reaches PHP code as a list of blocks and not as one string. Text arrives as a `TextBlock`, tool use as a `ToolUseBlock` and thinking as a `ThinkingBlock`, and a single Claude API response may combine these types. The Anthropic PHP SDK places the list in `$message->content`, where `$message` is the return value of `$client->messages->create()`. Since the array is mixed, check each block before reading type-specific fields:

```php
foreach ($message->content as $block) {
    if ($block->type === 'text') {
        echo $block->text;
    }
}
```